Reading a project's tags from a shell takes one request to the Claude Admin API, provided the organization is an eligible Claude Enterprise organization in the project tags beta:

```bash
curl https://api.anthropic.com/v1/organizations/apps/projects/$CLAUDE_PROJECT_ID/tags \
    -H 'anthropic-version: 2026-10-21' \
    -H 'anthropic-beta: ce-project-tags-2026-10-09' \
    -H "Authorization: Bearer $ANTHROPIC_API_KEY"
```

The bearer token is an organization-level Admin API key scoped to `read:project_tags`. Dropping `anthropic-version` is allowed, but omitting `anthropic-beta` leads to a `404`. The endpoint this command reaches is Get Project Tags.